**NDA Project in Claude works well. How do I do MSAs next?**

Repeat the same approach with a new Project. Upload your MSA playbook and MSA template, then ask Claude for a separate standards guide and for project instructions to use in a new MSA Review Project. You can ask that the MSA guide follow the same structure as your NDA guide. A prompt might read: "I'm uploading our MSA playbook and template. Create a separate standards guide for MSA reviews following the same structure as the NDA guide, and give me project instructions for a new MSA Review Project." The method also carries over to other high-volume agreements, including vendor agreements and employee contracts.